Annika looks after Claude for a marketing agency. She is happy for account managers to approve campaign lookups permanently, but she wants a prompt whenever Claude changes something, such as a budget.

The key for this in Claude Desktop on 3P is `mcpWriteToolsAlwaysAllowEnabled`. Normally a user in the Claude tab can click **Allow for all tasks** to save an approval for a tool of a plugin's remote MCP (Model Context Protocol) server. With the key set to `false`, any tool that the server doesn't mark as read-only loses that option in the prompt, and Claude doesn't use saved approvals for it. The server's marking decides which tools count.

One exception affects her plan: scheduled runs still use those saved approvals. Setting `mcpScheduledTaskApprovalLifetimeDays` to any value stops scheduled runs from using them.